A quality manager has a specific worry about automated reports: the analysis underneath may be right while the summary on top is wrong. He asks whether the Claude for Manufacturing plugin, in Anthropic's `claude-plugins-official` repository, guards against that.

The plugin's shared file `computed-figures.md` exists to stop exactly this failure, in which a skill does the work correctly and then writes the summary from memory. Its examples are a summary that says "eleven maintenance records" where the data holds six, "3.1× the control limit" where the division gives 2.36, and "five orders" where the file has six, with the customer's own order being the one missed. Each figure is stated with total confidence, and the file notes that each is the first thing a quality manager or an estimator will check. Its remedy is to have code compute every number and print it from the result.